**I figured I'd need a second Claude API call to get a clean category out of a free-text classification reply. True?**

One call is enough if the prompt has Claude put each part of its answer in separate XML tags. Anthropic's ticket routing example asks for a `<summary>` and an `<intent>`, so a regular expression can pull out either one without touching the other. In Python, with the reply text in `summary_and_intent`:

```python
import re

summary_match = re.search(r"<summary>(.*?)</summary>", summary_and_intent, re.DOTALL)
summary = summary_match.group(1).strip() if summary_match else ""

intent_match = re.search(r"<intent>(.*?)</intent>", summary_and_intent, re.DOTALL)
intent = intent_match.group(1).strip() if intent_match else ""
```

Each value can then be used separately. For example, `intent` by itself can decide which team or person receives the ticket.